Two developers on a games studio's build team want different things from Claude in their shared Slack channel. Ana needs a variable naming the staging region, and Viktor wants his own personal values, plus a deploy token.

In Claude Tag, Anthropic's Slack app, an admin sets environment variables on the environment that the channel's sessions run on, and every session in the channel reads them. Ana's request fits: the admin adds the region variable once, and all sessions in the channel see it. Viktor's personal values don't fit, because there is no per-person environment to customize. His token shouldn't become a variable either. The values are readable in every session on the environment, so he should ask an admin to add the secret as a connection, which holds a service's credentials.